Class 1, orphan record, in the `data-consolidate` skill of Claude for Manufacturing is a record that references a key which does not exist at all on the other side of a join. The skill detects it when the key is well-formed and no rung of its normalization ladder (the numbered steps for reconciling key formats) produces a match. For a production record citing a missing work order, there are three very different explanations: somebody ran an unauthorized job, the work order was deleted after the fact, or the two exports are from different dates.